The copyright guardrail in the k12-lesson-differentiation skill, published in Anthropic's anthropics/k12-teacher-skills repository, tells Claude to always write original content. When a lesson draws from a named curriculum such as Illustrative Mathematics (IM) or OpenSciEd, that curriculum may be used only to understand structure, scope, task context and standards alignment. Claude must never reproduce student-facing text, activity narratives, investigation prompts, comprehension questions or problem contexts verbatim. Each subject reference file carries a **Copyright** line with details for that subject.